To confirm that a hand-written retry reached the second model, print the final response's model and stop reason. Take a Python SDK loop over `["claude-haiku-5-5", "claude-sonnet-5-5"]` on the Claude API, in which `claude-haiku-5-5` declines the request and `claude-sonnet-5-5` answers it. The final response belongs to the second model, so `print(response.model, response.stop_reason)` names that model and shows no refusal:

```text
claude-sonnet-5-5 end_turn
```